**Q: My understanding is that the Zoom plugin suggests measuring co-browsing against plain phone support. Is that one of its metrics?**

It is. The customer support co-browsing guide in the partner-built Zoom plugin (`anthropics/knowledge-work-plugins`) names five key metrics for Zoom Cobrowse effectiveness: average session duration, issue resolution rate, customer satisfaction (CSAT), time saved versus phone support, and conversion rate, meaning form completion. Its example collects per-session values and sends them to an analytics service under the event name `cobrowse_session_completed`:

```javascript
const metrics = {
  sessionDuration: calculateDuration(startTime, endTime),
  issueResolved: true,
  customerSatisfaction: 5,
  formFieldsCompleted: 12,
  annotationsUsed: 8
};

analytics.track('cobrowse_session_completed', metrics);
```